**`files.export` targets for Slides, Drawings and Apps Script**

`files.export` in the Google Drive API v3 allows different targets per source type. The google-drive-api skill in Anthropic's claude-tag-plugins repository lists these:

- Slides: `text/plain`, `application/pdf`, `application/vnd.oasis.opendocument.presentation`, `application/vnd.openxmlformats-officedocument.presentationml.presentation` (.pptx)
- Drawings: `image/png`, `image/jpeg`, `image/svg+xml`, `application/pdf`
- Apps Script: `application/vnd.google-apps.script+json`

The allowed formats can also be queried live:

```
GET /about?fields=exportFormats
```